A public library's book-recommendation function on Cloud Functions already has its own Google service account. The volunteer maintaining it is stuck on the other half: what must exist at Anthropic before the Claude API trusts that identity?

Workload Identity Federation (WIF), which trades a Google identity token for a Claude API access token, needs three resources in the Anthropic organization: a federation issuer, a service account and a federation rule. A single Claude Console wizard produces all of them. The volunteer opens the Workload identity page at `platform.claude.com/keys/workload-identity`, clicks **Connect workload** and picks the **Google Cloud** tile. The wizard then walks through registering the issuer, creating the service account and creating the rule. This requires permission to create those three resource types in the organization.

If the library later sends the configuration to the Admin API, the values stay the same as those entered in the wizard.